**Exam question with answer: reading two Claude API cache probe runs**

*Question.* A developer receives a prompt-caching change for a recipe assistant built on the Claude API. The change comes with a cache probe, a scratch script that sends one representative request twice with byte-identical content. The developer runs it on the old code and on the new code. The token counts here are invented for the exercise.

| Meter | Old code, request 1 | Old code, request 2 | New code, request 1 | New code, request 2 |
|---|---|---|---|---|
| `input_tokens` | 6200 | 6200 | 200 | 200 |
| `cache_creation_input_tokens` | 0 | 0 | 6000 | 0 |
| `cache_read_input_tokens` | 0 | 0 | 0 | 6000 |
| `output_tokens` | 310 | 295 | 305 | 320 |

Which run exits non-zero, and which number decides it?

*Answer.* Only the run on the old code fails. Each run prints eight numbers, two cache meters and two regular meters for each request, but the failure exit looks at a single one: `cache_read_input_tokens` on request 2. The old code shows 0 there and the new code shows 6000.

Two numbers are distractors. The new code also has a zero cache read on request 1, which the exit rule ignores. The differing `output_tokens` values play no part in the exit either.

*Why was the script included?* A caching change should be delivered with its probe so that the developer can make this before/after comparison personally. Both runs spent real tokens, four requests in all, and a probe may execute the project's tools, so each run needs approval first. Tools that mutate state call for a scratch environment.